**The production app in Linked billing is a long-term choice**

The production app is the OAuth app, registered in the Claude Console, that a product's customers approve so that their own Claude organization pays for their usage. Under Linked billing, a beta feature of Claude Platform OAuth, this should remain the same single app for as long as the product offers the feature. A customer's connection works only with the app that the customer linked, and every app keeps its own connections.